In the Claude Messages API, `fallbacks` is the request field for server-side fallback, the beta feature that runs a refused request again on another model inside the same call. The field has three incompatibilities. It can't be used with batch processing, it can't accompany a fallback credit token, and it can't be combined with the client-side fallback middleware. A request that relies on any one of those three has to go without `fallbacks`.